No CLM record gets created for an NDA triaged RED, since the next step there is the lawyer's decision. The other two results are handled with an offer: a YELLOW NDA prompts Claude to propose a record carrying a note of the flagged items, and a GREEN NDA prompts it to propose a record in the standard NDA workflow. These rules hold when a CLM system is connected, and they are set by nda-review, the triage skill in the commercial-legal plugin of Anthropic's claude-for-legal repository.